**Agent Skills FAQ: Models, Managed Agents, Microsoft Foundry and Data Handling**

*What is an Agent Skill?*
It is a modular capability made of instructions, metadata and optional resources such as scripts or templates. Claude draws on it automatically when it is relevant to a request.

*Do I need a particular Claude model?*
No. Every model supports Agent Skills, so wanting Skills does not narrow your choice among models such as `claude-opus-5-6`, `claude-sonnet-5-6` and `claude-haiku-5-5`.

*How does a Managed Agent get its Skills?*
There are two routes. You can attach skills through the `skills` array on the agent, or you can mount a GitHub repository on the session and load them from there.

*Can I use Skills on Microsoft Foundry?*
Yes, through the Messages API and with all models, under two conditions. The deployment must be hosted on Anthropic. Also, Foundry does not support the endpoint that downloads a skill version, `GET /v1/skills/{skill_id}/versions/{version}/content`.

*Are Skills covered by zero data retention (ZDR)?*
They are not. Agent Skills is ineligible for ZDR, and Anthropic keeps Skill definitions and execution data under its standard retention policy.

*What about HIPAA?*
Agent Skills is not eligible for HIPAA either.

*Which endpoints do those data-handling terms cover?*
They cover `/v1/skills` and any `/v1/messages` request that uses `skills`. A Messages API call that loads a Skill therefore falls under these terms just as a direct call to the Skills endpoint does.